A systems programmer who prefers plain shell commands tried to reconnect to a Claude Code background job. The command printed an error and dropped him back at the prompt.

`claude attach <id>` handles a dead terminal host, the process that runs a background session's terminal, in one of two ways. If the session is already marked failed for a dead host, the command restarts it. Otherwise it prints the cause and exits:

```text
Couldn't attach to <id> — This session's terminal host process died (the conversation is saved) — run `claude attach <id>` again to restart it on a fresh host.
```

He runs the same command a second time. Claude Code prints `Session <id>'s terminal host died — restarting it on a fresh one…` and reopens the session. Rows that run a shell command can't be restarted like this.